No migration is needed when a project begins hill-climbing (editing a Claude-powered app and rescoring it on a fixed eval) with results from an earlier eval already on disk. Its directory and file layout stay as they are. What matters is that every run records each case's complete transcript together with its `model`, `usage` and grade dict, all drawn from a single model call. A project with no such history creates a new working directory, and the default for that fresh start is `.claude/hillclimb/<flow-name>/`.